**Refusing a protocol version on purpose**

Dmitri maintains a weather-data server built on the Model Context Protocol (MCP). When a request names a protocol version he doesn't handle, his code returns a generic "bad request" message. He wonders whether a version he has never heard of needs a different reply than one he deliberately dropped.

MCP revision `2026-07-28` treats both cases alike. A server that does not implement the requested version MUST respond with an `UnsupportedProtocolVersionError` that lists the versions it does support. The rule holds whether the version is unknown to the server or is a known version that the server has chosen not to support.

Dmitri replaces his generic message with this error, JSON-RPC code `-32022`, and puts his versions in the `supported` list. A client can then pick a mutually supported version from that list and retry the request.